Elena builds firmware with Claude Code's Bash tool running in a sandbox. When she asked Claude to download a dependency from a new vendor's server, it used to say the host was blocked without even trying, so she fetched such files by hand.

That behavior traced to the sandboxed Bash tool's prompt, which listed the allowed network hosts and led Claude to assume that unlisted ones were blocked. Claude Code 2.1.243 (August 25, 2026) changed the prompt to stop listing allowed hosts. After the change, Claude attempts the request, and the user can approve new hosts. On 2.1.243 or later, Elena asks for the download as usual, lets Claude try it from the sandboxed Bash tool, and approves the vendor's host if she wants the request to go through.